On the third attempt, setup finally passes for the Claude Enterprise MCP tunnel serving a bike rental app's fleet tools. The developer collected several setup tokens along the way and is about to close the ticket.

Some work remains:

1. Finish the install or procedure that setup interrupted.
2. Ask an Owner to revoke, under **Setup tokens**, each token obtained for this install that isn't already revoked.
3. On Helm, delete any `tunnel-setup` Secret.
4. Check the tunnel's certificate authorities (CAs).

The timing of the last step varies. If setup added a CA, or the surrounding procedure goes on to serve a new certificate, wait until that certificate is served. In other cases, check immediately. For research preview tunnels, this applies on release 3.0.0 or later.